**Values accepted by `timeout` in the Anthropic Python SDK**

`timeout` takes either a float, read as seconds, or an `httpx2.Timeout` object for more granular control. On the `Anthropic` constructor it becomes the default for all Claude API requests from that client, and through `with_options()` it overrides the limit for one request.

```python
import httpx2
from anthropic import Anthropic

client = Anthropic(timeout=20.0)  # 20 seconds

client = Anthropic(
    timeout=httpx2.Timeout(60.0, read=5.0, write=10.0, connect=2.0),
)

client.with_options(timeout=5.0).messages.create(
    max_tokens=1024,
    messages=[{"role": "user", "content": "Hello, Claude"}],
    model="claude-opus-5-6",
)
```